**Q: We've used Zoom's API for years, but I always mix up the TSP write scopes. How do the plain, admin and master ones compare?**

The classic OAuth scope reference in the Zoom plugin (Anthropic's knowledge-work-plugins repository) lays them out this way:

- `tsp:write` covers four APIs: adding a user's TSP account, updating a TSP account, deleting a user's TSP account and setting the global dial-in URL for a TSP user.
- `tsp:write:admin` covers those four and also "Update an account's TSP information".
- `tsp:master` is for viewing and managing a sub account's TSP account info. It covers all eight TSP APIs: the five write APIs above and three read APIs, which list a user's TSP accounts, get a user's TSP account and get the account's TSP information.